**Q: Am I right that the copyright mode of the ip-legal infringement triage looks at fair use but won't actually rule on it?**

That's right. The infringement-triage skill in Anthropic's claude-for-legal ip-legal plugin includes fair use among the factors that Claude walks through in copyright mode, yet it does not decide fair use as a matter of law. Its reason is that fair use is fact-intensive and is reserved for the attorney and, ultimately, the court.

In the memo, the fair-use factors appear with a flag and a direction: toward the senior party, toward the accused, or mixed. For non-lawyer users, the skill also warns that relying on "it's fair use" based on the triage alone has legal consequences.